A per-message effort change is a Claude API setting that moves a conversation to a new effort level at one of its messages. While thinking is off, a model that enforces constant effort refuses such a change when it names a level other than the one already in effect. The refusal is a 400 `invalid_request_error`, and the message ends with two suggestions: `Use effort '{current}', or enable thinking.` Here `{current}` is the level in effect before the change, and enabling thinking means adaptive thinking. The `"between_tools"` type on Claude Sonnet 5.5 counts as thinking off in this wording.